**Asking Claude a question that spans several pictures**

A question such as "Is there a common theme between both images?" cannot be answered from one picture, and the same goes for comparing images or working out the relationship between them. The pictures do not have to be split over separate messages. With Claude on Amazon Bedrock, they can all travel in one message together with the question. The way to do it is to add multiple image parts, one per picture, while staying within the limit of 20 images across all messages in a request.